The `content` field of a Zoom RTMS media message is handled in two ways in the partner-built Zoom plugin's RTMS lifecycle guide (anthropics/knowledge-work-plugins). For audio (`msg_type` 14), video (15) and screen share (16) it is base64-encoded, so it is decoded into a buffer and processed with `msg.user_name` and `msg.timestamp`. For transcript (17) and chat (18) it is read directly as text and paired with `msg.user_name`.

```javascript
case 14:  // Audio
  const audioBuffer = Buffer.from(msg.content, 'base64');
  processAudio(audioBuffer, msg.user_name, msg.timestamp);
  break;

case 17:  // Transcript
  console.log(`${msg.user_name}: ${msg.content}`);
  break;
```